Sonnet models in the 5 series, namely Claude Sonnet 5, Claude Sonnet 5.5 and Claude Sonnet 5.6, have a base input price of $2 and an output price of $10 per million tokens (MTok). A write to the 5-minute prompt cache is $2.50 / MTok and a write to the 1-hour cache is $4 / MTok on all three. Only cache hits and refreshes, the reads of a cached prefix, vary: $0.20 / MTok on Claude Sonnet 5 against $0.10 / MTok on Claude Sonnet 5.5 and Claude Sonnet 5.6.